An Agent Skill, a version of it, a deleted Skill, and a deleted version each have a type in the beta Skills namespace of the Claude SDKs, `client.beta.skills`, on releases that dropped `skills-2025-10-02` (Java 2.59.0 and Python 1.2.0 among them). The Skill itself is `BetaSkill` and a deleted Skill is `BetaDeletedSkill`. For versions, PHP code calling `$client->beta->skills` on 0.45.0 or later sees `SkillVersion` and `DeletedSkillVersion`. The other SDKs prefix those two names, giving `BetaSkillVersion` and `BetaDeletedSkillVersion`.